An engineer at a publishing company is building a settings form for her team's Claude API environments. When someone blanks the notes box, her code sends `""`, and she is puzzled that the result comes back as an empty string when she expected no value at all.

The Claude API's beta Update Environment method, `POST /v1/environments/{environment_id}`, treats three cases of the `description` parameter differently:

- Leaving `description` out of the body preserves the current description.
- Sending null clears it to null.
- Sending an empty string stores an empty string.

To clear the text fully, her form should send:

```json
{"description": null}
```

When the user has not touched the box, the form can omit the field. It should also cap input, since `description` has a maximum length of 1024.